A transit app's trip helper still runs on `claude-haiku-4-5-20251001`. Its maintainer read that Claude reasons between lookups by default, yet wants to know whether that covers this model before changing any code.

It does not apply automatically. Interleaved thinking, which is thinking between tool calls, works on Claude Haiku 4.5 only under two conditions together:

1. The request uses extended thinking, which is deprecated.
2. The request includes the beta header `interleaved-thinking-2025-05-14`.

Claude Opus 4.5 (`claude-opus-4-5-20251101`) has the same requirement, and it holds on every supported platform.

The maintainer can combine the two, accepting the dependence on a deprecated feature and a beta, or move to another supported model such as Claude Haiku 5.5 (`claude-haiku-5-5`). There, interleaved thinking is part of adaptive thinking, which makes it on by default in the Messages API.